**My helper does `obj._request_id` on anything the Claude client hands it, content blocks included. It works only some of the time. What's the rule?**

In the Anthropic Python SDK, the place to read the request ID (the identifier to include when reporting a request to Anthropic) depends on the call. After `client.messages.create()`, read `_request_id` on the top-level object. Inside a `with client.messages.stream(...) as stream` block, read `stream.request_id`, which has no leading underscore.

```python
from anthropic import Anthropic

client = Anthropic()
messages = [{"role": "user", "content": "Hello, Claude"}]

message = client.messages.create(
    max_tokens=1024, messages=messages, model="claude-opus-5-6"
)
print(message._request_id)

with client.messages.stream(
    max_tokens=1024, messages=messages, model="claude-opus-5-6"
) as stream:
    print(stream.request_id)
```

Your failures come from two cases: reading `_request_id` on a nested object, such as a content block, or on a message built from a stream raises `AttributeError`.